`events->list()` followed by `pagingEachItem()` gives PHP code the events of a Claude Managed Agents session one item at a time, ready for a `foreach` loop. The chain has two uses. It polls a session, as in the loop below that prints each event's type and ID, and it loads the session's history when an application reconnects to the live event stream.

```php
foreach ($client->beta->sessions->events->list($session->id)->pagingEachItem() as $event) {
    echo "{$event->type}: {$event->id}\n";
}
```